**Which event carries a human's yes or no on a tool call?**

*We want a reviewer to click Allow or Reject when our agent pauses before using a tool. Claude Managed Agents. Do I reply with a normal message saying "approved"?*

No, approvals have a dedicated event: `user.tool_confirmation`. It approves or denies a tool call that paused for approval, so both of your reviewer's buttons send it, through `POST /v1/sessions/{id}/events`.

Expect a pause in two situations. One is a call under `always_ask`. The other is a call under `auto` for which the server reached no determination. Your review screen therefore has to handle paused calls even for tools on `auto`. While the session is blocked on the confirmation, it sits idle with `stop_reason: requires_action`.